**Can I get a working curl command for reading a Claude Tag Slack workspace?**

*"Just want something to paste into a terminal to look up one workspace."*

This calls the beta Get Slack Workspace endpoint of the Claude API:

```bash
curl https://api.anthropic.com/v1/organizations/claude_tag/slack_workspaces/$ID \
    -H 'anthropic-version: 2026-10-21' \
    -H 'anthropic-beta: experimental-claude-tag-2026-10-21' \
    -H "Authorization: Bearer $ANTHROPIC_API_KEY"
```

Set `ID` to the workspace's identifier, which starts with `slws_`, and `ANTHROPIC_API_KEY` to your API key, which is sent as a bearer token in the `Authorization` header. The double quotes on that last header let the shell expand the variable. Since the command has no `include_inherited` parameter, the returned `settings` hold only what the workspace itself stores.